**Shape of a `file_upload` call**

A `file_upload` call from the Claude API's browser use tool (`browser_toolset_20260801`, with this optional member enabled) arrives as a `tool_use` block. `name` holds the member, `toolset_name` is `"browser"`, and `input` carries the element reference, the files and an optional tab:

```json
{
  "type": "tool_use",
  "id": "toolu_01N7gVzFEfZjLjgsYwnrPgrF",
  "name": "file_upload",
  "toolset_name": "browser",
  "input": {
    "target": { "type": "ref", "ref": "ref_12" },
    "paths": ["/home/user/uploads/summary.pdf"],
    "tab_id": "tab-2"
  }
}
```